**If an event has `transparency_log_leaf_index`, can I mark it as verified?**

No. On the Claude Compliance API's Activity Feed, an Access Transparency event carries `transparency_log_leaf_index` to say where it sits in your organization's transparency log (beta). The position is zero-based, so an index of 0 refers to the first leaf, a leaf being the serialized form of an event in the log.

The field tells you where to look and proves nothing on its own. Before you treat the event as committed, always verify inclusion: check an inclusion proof, which shows that this specific event is present at that position under a signed checkpoint.